**When even a sandboxed read-only command asks for approval**

A sandboxed read-only Bash command can prompt in Claude Code although `sandbox.autoAllowBashIfSandboxed` is `true`. One cause is a bare `Bash` ask rule during planning, which makes every Bash command ask. If no ask rule exists, the built-in read-only commands go ahead silently and the remaining shell commands face the regular permission flow. In both cases the sandbox is not standing in for the prompt, because Claude Code skips that substitution in plan mode.